**Which things can I do in Claude Code without blowing away the prompt cache?**

The prompt cache matches the start of each request exactly, so the safe actions are those that only add to the end of the conversation or leave the request untouched:

- Editing files in your repository
- Editing CLAUDE.md mid-session
- Switching between the Manual and accept edits permission modes
- Changing output style
- Invoking skills and commands
- Running `/recap`
- Rewinding the conversation
- Spawning a subagent

Two exceptions are worth knowing, since a model switch triggers a slow uncached turn. A skill or command whose `model` value applies can switch models for that turn, and under the `opusplan` model setting, entering or leaving plan mode can also be a model switch.